**Can I trust `access_transparency` in the response to an update?**

*After updating Compliance Settings through the Claude API, the response showed `access_transparency` as `disabled`. So Access Transparency is definitely off, right?*

Not necessarily. When the Access Transparency status can't be read, an update to Compliance Settings still saves, but it then reports `disabled` whatever the real status is. A `disabled` value from an update can therefore be wrong.

To check, get the settings again with `GET /v1/organizations/compliance_settings`, a beta organization endpoint. The GET behaves differently: if the status can't be read, it returns an error. Send `anthropic-beta: efs-2026-10-01` on that request, because the read-only `access_transparency` field is returned only with that header and only when Access Transparency is available to the organization.